A homework-feedback tool for a writing course builds its Claude API prompt by gluing strings together: grading directions, background on the assignment, then the student's essay. The developer separates them with rows of dashes and hopes Claude Opus 5.6 can tell which part is which.

XML tags are the better separator. They help current Claude models, including Claude 4.6 and later models and Claude Haiku 4.5, parse complex prompts unambiguously, especially prompts that mix instructions, context, examples, and variable inputs. Giving each type of content its own tag reduces misinterpretation:

```xml
<instructions>Give three suggestions for improving the essay.</instructions>
<context>This is a first-year persuasive writing assignment.</context>
<input>{{STUDENT_ESSAY}}</input>
```

Here `{{STUDENT_ESSAY}}` is a placeholder that the application fills in. The essay is the variable input, the part that changes on every call.